Luca inherited an invoicing app whose Messages API calls are scattered across a dozen files. He needs to learn which calls still opt in to beta features, which ask for JSON, and what length caps they set, without reading every file.

The app's OpenTelemetry traces can tell him. The `anthropic.messages.create` span, emitted for Messages requests by the Claude API and the Anthropic SDK, includes these attributes:

- `anthropic.beta` is a string array of the beta names in the request's `anthropic-beta` header.
- `gen_ai.output.type` is `json` when the request sets the output format to JSON.
- `gen_ai.request.max_tokens` is the request's `max_tokens`, as an integer.

Luca lists the distinct values of `anthropic.beta` to inventory the betas. For output format he checks whether `gen_ai.output.type` is present, since it is absent on requests that don't set JSON.